`/brand-voice:generate-guidelines` is the command in Tribe AI's Brand Voice plugin for Claude Cowork that produces brand voice guidelines. After the sources have been classified and analysis delegated as needed, it tells Claude to synthesize the findings into unified guidelines. Two components are named for that output: a "We Are / We Are Not" table and a tone-by-context matrix, which sets out tone according to context.